`RateLimitError` from Voyage AI is what the February 2024 Claude Cookbook Python notebook "Retrieval-augmented generation using Pinecone" guards against when embedding batches. A code comment noted that Voyage allowed 300 requests per minute at that time. Each batch call to `vo.embed` on the Voyage client sits inside a try/except loop that catches any `Exception`, sleeps 5 seconds and tries again until the call succeeds:

```python
from time import sleep

done = False
while not done:
    try:
        res = vo.embed(descriptions_batch, model="voyage-2", input_type="document")
        done = True
    except Exception:
        sleep(5)
```